**Q: Which background colors, with hex codes, does the lbo-model skill use if I don't specify any?**

The lbo-model skill in Anthropic's anthropics/financial-services repository has a default fill palette for leveraged buyout models, which applies unless the user or the template specifies other colors:

- Section headers, such as Sources & Uses, get dark blue `#1F4E79` with white bold text.
- Column headers, such as Year 1 and Year 2, get light blue `#D9E1F2` with black bold text.
- Input cells get light grey `#F2F2F2` or just white.
- Formula cells stay white with no fill.
- Key outputs, such as IRR, MOIC and Exit Equity, get medium blue `#BDD7EE` with black bold text.